**What a `~~` prefix marks in a plugin**

A value such as `~~Jira`, with two tildes in front, marks a customization point in a plugin. Claude is told to look for these `~~`-prefixed values before anything else when setting up MCP connections, and next to check whether an earlier phase of customization already revealed the user's tool. Those instructions open the MCP workflow of the cowork-plugin-customizer skill, which is part of Anthropic's cowork-plugin-management plugin.